Archiving a contact property and bringing it back are covered by a pair of tools, `contact_properties_archive` and `contact_properties_unarchive`. Creating, fetching, listing and updating properties fall to `contact_properties_create`, `contact_properties_get`, `contact_properties_list` and `contact_properties_update`. For the contacts themselves there are `contacts_create` and `contacts_batch`. All eight appear in the tool list of Bird, a communications plugin in the Claude marketplace.